Yesterday, Malik asked Claude to install an image-conversion utility while working on his photography site in a Claude Code cloud session. Today he started another session and the utility was missing, so he has begun pasting the same install request at the top of every prompt.

Asking Claude to install packages mid-session works, but those installs don't carry over to other sessions. For a package that isn't pre-installed and is needed regularly, the right place is the cloud environment's setup script: a Bash script that runs when a new cloud session starts, before Claude Code launches. Malik edits his environment, selects the **Setup script** row, enters the install command, and saves. Mid-session installs remain useful for a tool needed only once. Cloud sessions are available on Pro, Max, Ultra, and Team plans, and with Enterprise seats that include Claude Code.